A developer working on a fitness-plan generator wanted to see agent runs in a browser, so she began a small HTML page that calls the Claude API directly. It needs her API key pasted into the page's script, and she would prefer to skip that step.

The `ant` CLI already provides a browser view for Managed Agents sessions:

```sh
ant beta:sessions connect sesn_011CZkZAtmR3yMPDzynEDxu7 --web
```

The command serves the Console's session viewer from a local server on `127.0.0.1`. The page talks only to the local `ant` process, and that process makes the API calls. Credentials therefore never leave the CLI, and she has no key to put in the browser. `ant` resolves credentials itself, from sources such as `ANTHROPIC_API_KEY` or a profile.

The page depends on the process, whose server runs until she presses Ctrl+C.